A sales rep, between customer calls, types "Price 250 of PN-4402-A" and nothing else. No request form has been filled in, and he worries he will just be told to come back with the paperwork.

The quote-build skill in Anthropic's Claude for Manufacturing plugin tells Claude that having no intake form is not a reason to build nothing. His message counts as a minimal intake: the part and quantity are stated by the user, and everything else is null and goes on the missing register, the list of what is still unknown. Claude builds the cost from the highest material-price preference available. If only standard cost exists, that is the third preference, and it is labelled that way. The skill reasons that a buildup with a labelled weaker basis is what the estimator asked for, while stopping on the missing form hands back nothing.